**Q: I believe a new agent created with Anthropic's Terraform provider starts at version 1 and goes up from there. True? And what else can I read back from it?**

True. On the `anthropic_beta_agent` resource, which manages a Claude Managed Agents agent, `version` is a number giving the agent's current version. It starts at 1 and increments when the agent is modified. It is one of five read-only attributes, and the other four are strings:

- `id`: the ID of the resource
- `created_at`: a timestamp in RFC 3339 format
- `updated_at`: also an RFC 3339 timestamp
- `archived_at`: when the agent was archived, or null if it is not archived